**How to prepare a self-hosted runner for Claude Code 2.1.317**

A self-hosted runner polls a server and hosts Claude Code sessions. These steps cover what an operator should review when moving to 2.1.317.

**Step 1: Decide how nested runs are identified.** A nested run is a `claude -p` command executed inside an existing session. In earlier versions, such a run used the enclosing session's ID and transcript. To get that behavior on 2.1.317, set the new environment variable to `1` on the runner:

```
CLAUDE_CODE_DISABLE_NESTED_SESSION_ID=1
```

**Step 2: Learn the new handling of server errors.** After a 5xx response, the runner's next poll opens a new connection and no longer reuses the one that failed. Runner sessions do the same, opening new connections after such an error. Two status codes are outside this rule: 501 and 529.

**Step 3: Learn the new handling of silent connections.** When a heartbeat gets no answer, a runner session used to try each idle connection in turn. It now opens new connections.

**Step 4: Review any telemetry you collect.** Claude Code 2.1.317 added four attributes to its OTel (OpenTelemetry) output, and they appear on metrics, events and spans:

- `anthropic.plan`
- `anthropic.seat_type`
- `anthropic.provider`
- `anthropic.custom_base_url`